**A replacement key for the same environment ID**

To give your workers a new credential without creating a new environment, you need three things on self-hosted Claude Managed Agents: the server API key in `ANTHROPIC_API_KEY`, the environment's ID, and a route to the server. That route is either a running port-forward, reached at `http://127.0.0.1:8400`, or another address where you reach the server, which needs no port-forward. The route's address goes in `-base-url`. The admin CLI command is `cma-server-admin mint-key`:

```bash
echo "$ANTHROPIC_API_KEY" | ./cma-server-admin mint-key \
  -base-url http://127.0.0.1:8400 -env <environment-id> -key-file -
```

Look on standard error for the ID and expiry of the key that it prints.